Rafael is a freelance test-automation consultant with access to two clients' organizations, and each has a project for its checkout flow. He asks Claude to look at the checkout tests without naming a client. Will Claude guess, or check with him?

The testdino-health skill from the TestDino plugin (in the anthropics/claude-plugins-community GitHub repository) tells Claude when to ask. With the project unclear, Claude is to call TestDino's `health` tool first, which confirms the organizations and projects the user can access. The skill then says: "After `health`, ask the user which organization or project they want only if the correct target is still ambiguous."

Two projects fit Rafael's request, so the target remains ambiguous and the skill has Claude ask which one he means. Had the `health` response left a single clear match, the skill's condition for asking would not be met, and Claude would be told to proceed with that project.